A scheduled task in Claude Code runs autonomously, which means Claude has no way to ask clarifying questions while doing it. The prompt therefore needs to be explicit on two points: what success looks like, and what should be done with the results. The following example names which PRs to review, how to report issues, and where the summary goes:

```text
Review open PRs labeled `needs-review`, leave inline comments on any issues, and post a summary in the `#eng-reviews` Slack channel.
```